**URL for Claude Code stats: is it under `/analytics/`?**

*I guessed `/v1/organizations/analytics/claude_code` for the Claude Code Analytics API, going by the name. Is that right?*

That guess points at the wrong family of endpoints: the `/v1/organizations/analytics/` prefix belongs to the Claude Enterprise Analytics API. The Claude Code Analytics API lives at `https://api.anthropic.com/v1/organizations/usage_report/claude_code`, and you give it a date through the `starting_at` query parameter. In cURL, send a Console Admin API key in `x-api-key` along with the `anthropic-version` header:

```bash
curl "https://api.anthropic.com/v1/organizations/usage_report/claude_code?starting_at=2025-09-08" \
  -H "anthropic-version: 2026-10-21" \
  -H "x-api-key: $ANTHROPIC_ADMIN_KEY"
```

Here `ANTHROPIC_ADMIN_KEY` is an environment variable holding the Console Admin API key that an organization admin created.